**Recent plugin numbers that are missing or that change**

Two things can surprise someone pulling recent plugin analytics from the Claude API. Asking for a too-recent day fails, and the error message states the latest day that is available; the usual delay is one day, but it depends on the query. Numbers for a recent day can also shift by a few percent when fetched again days later, because they may be revised. Both behaviors belong to the Get Plugin Usage endpoint, `GET /v1/organizations/analytics/plugins`.